The HIPAA configuration for a Claude organization, unified or earlier, allows developers' computers to permanently delete idle local work once it is applied. The threshold is 30 days of idleness, or the cleanup period that the administrator or the developer set. Affected data includes Claude Desktop Code tab sessions, Cowork (local mode) tasks, and Claude Code transcripts and prompt history. Deletion can begin within minutes of the app next opening, so ask developers to back up local work before you deploy managed settings.